**I handle everything inside one `stream.each` loop in the Anthropic Ruby SDK. Is there an event that tells me the entire message is ready, so I can process it right there?**

There is: `Anthropic::Streaming::MessageStopEvent`. The `MessageStream` from `client.messages.stream` yields it when a full `Message` object has been accumulated, and that message is available as `event.message`. Add a branch for it next to your other cases:

```ruby
stream.each do |event|
  case event
  when Anthropic::Streaming::TextEvent
    print(event.text)
  when Anthropic::Streaming::MessageStopEvent
    puts(event.message.to_json)
  end
end
```

Don't confuse it with `Anthropic::Streaming::ContentBlockStopEvent`, which is yielded when a `ContentBlock` has been accumulated and exposes `event.content_block`. `MessageStopEvent` is the one that carries the whole message.